# Worked example: a VS Code user tunes Claude Code's IDE behavior

Priya works in VS Code and sometimes runs Claude Code from a separate terminal window. She has three wishes: she wants to manage the Claude Code IDE extension herself, approve edits without leaving the terminal, and have extension sessions reach the browser immediately. Her `~/.claude.json` gains three global config keys:

```json
{
  "autoInstallIdeExtension": false,
  "diffTool": "terminal",
  "claudeInChromeDefaultEnabled": true
}
```

**Running `/ide` from the external terminal.** With the default of `true`, the command would install the extension in a running VS Code, Cursor, or Devin Desktop. Because Priya set `autoInstallIdeExtension` to `false`, `/ide` leaves the install to her.

**Approving a change with VS Code connected.** Claude proposes an `Edit` and Claude Code asks for approval. Under the default `"auto"`, the diff would open in the diff viewer of the connected IDE, whether VS Code or JetBrains. Her `"terminal"` value keeps it in the terminal, and a `Write` change is handled the same way.

**Opening a session in the VS Code extension.** Priya runs Claude Code v2.1.287 or later, so `claudeInChromeDefaultEnabled` covers extension sessions in addition to the CLI. With `true`, the session connects to the browser as it starts. Had she written `false` or omitted the key, the connection would wait until she typed `@browser`.